Priya leads engineering operations at a logistics company and has been asked to roll out one shared configuration of Claude Code, Anthropic's agentic coding tool, to two hundred developers. She would prefer not to begin with an empty file.

The `examples/settings` folder of the anthropics/claude-code GitHub repository holds example Claude Code settings files that are primarily intended for organization-wide deployments like hers. They are meant as starting points, so Priya should pick the closest one and adjust it to fit her company's needs.

She should not copy one unchecked. The folder's README warns that the examples are "community-maintained snippets which may be unsupported or incorrect" and tells users, "You are responsible for the correctness of your own settings configuration." Whatever Priya deploys, verifying that it behaves as intended is her team's job.